A technical artist named Kofi builds his scenes by wiring nodes together. A programmer on his team calls a Zoom meeting method from code, but Kofi cannot find a matching node.

This is what the "Unreal Common Issues" guide calls a wrapper method mismatch. The guide belongs to the partner-built Zoom plugin in Anthropic's knowledge-work-plugins repository and covers the Zoom Meeting SDK for Unreal, where methods are exposed through a C++ wrapper and a Blueprint wrapper.

Its first check is to find out whether the method is available in the C++ wrapper, the Blueprint wrapper, or both. A method that the programmer calls in C++ is not necessarily offered in Blueprint. The second check is to validate Blueprint node signatures that were renamed or modified. For Kofi, that means looking for the node under another name and confirming its signature before he concludes that it is missing.